**Will a cost cut on Claude Platform affect quality?**

A developer lowering a Claude API bill can sort each option by whether it costs any quality. Caching prompts, trimming tokens, auditing the prompt against the current model and batching work all leave output quality as it was, so they are called free wins. Changing the model or effort level, capping output, setting session budgets, showing the model an elapsed-time clock or using a multimodel architecture swaps cost against intelligence, which makes these the tradeoffs. Behind either kind sits one backstop, the workspace spend limit.